**Anatomy of the TRES Finance balance validation report**

The TRES Finance plugin for Claude Code includes a skill named `tres-asset-balance-validation`. It compares the wallet balances recorded in TRES Finance with the balances that DeBank reports for the same EVM wallets, and it renders the result in two formats, HTML and PDF. The report is organized into five parts: summary cards, a filter bar, one card for each wallet, a list of skipped wallets that gives the reason each was not validated, and a Notes & Caveats section.

The summary cards come first and give the totals for the run. They state how many wallets were checked and how many assets were compared, then the counts of matched, minor, major, missing, untracked and position assets, and finally the match rate as a percentage.

Next is the filter bar, the one part that exists only in the HTML version. Its buttons narrow the report by status and are labeled All, Match, Minor, Major, Missing, Untracked and Position.

Each wallet then has a card with two components. At the top is a purple-themed DeFi Positions box, where position assets carry a purple dot indicator, a protocol label and dual status badges. Below it is the regular tokens table, in which every asset row lists:

- the symbol and the chain
- the TRES amount, with its fiat value
- the DeBank amount, with its fiat value
- the delta %, with the fiat delta
- a status badge

The last two parts, the skipped wallets list and Notes & Caveats, close the report. The notes cover sync lag, DeFi positions, native token aggregation, the price filter, and explanations of missing and untracked assets.